On Microsoft Foundry (hosted on Azure), progress updates reach fewer models than on any other supported platform. The beta, which shows Claude's short notes between tool calls through the Messages API, is listed there for Claude Opus 5.5, Claude Sonnet 5.6 and Claude Sonnet 5.5. Two of those three, Opus 5.5 and Sonnet 5.5, are also the only models listed on every platform that supports the feature; Sonnet 5.6 is missing from Amazon Bedrock.